When the egress gateway is enabled for self-hosted Claude Managed Agents, the server has to be told where two files are. One holds the key that the gateway presents to the server. The other is the certificate, in PEM format, of the certificate authority that belongs to the gateway. You give the path of the first in `egress.gateway_key_file` and of the second in `egress.ca_cert_file`; their environment variables are `CMA_EGRESS__GATEWAY_KEY_FILE` and `CMA_EGRESS__CA_CERT_FILE`. Both paths are mandatory with the gateway on.